An endpoint detection and response (EDR) sensor installed in the local Claude Cowork virtual machine (VM) connects to its vendor's cloud and reports activity, just as it does from the rest of the computer. Admins should know that the sensor can send telemetry and data out of the VM, outside the Cowork network allowlist. Running a sensor this way is available on Claude Desktop in beta for Team and Enterprise plans.